**What kind of object comes back when I retrieve a memory on Amazon Bedrock? What is a "memory," really?**

The Claude API's Retrieve a Memory endpoint on Amazon Bedrock (`GET /anthropic/v1/memory_stores/{memory_store_id}/memories/{memory_id}`) returns a `BetaManagedAgentsMemory` object. That object represents a text document located at a path inside a memory store. In the documented example response, it has a `type` of `"memory"`, a `path` field for its location, a `memory_store_id` for the store it belongs to, and a `content` field for the text. Retrieve calls use the `full` view by default, so the text is present unless you ask for `view=basic`, which makes `content` `null`.